Chapters keep arriving in fragments from a tool that drafts long equipment manuals. Its developer asks Claude for one small piece at a time and glues the pieces together, believing that a very long reply needs a special opt-in header.

On Claude 4 and later models, output of up to 128k tokens is native to the Claude API. No `output-128k-*` beta header is needed, and the C# code can stay out of the beta namespace. In the Anthropic C# SDK, two things are required: set `MaxTokens = 128000` on a `client.Messages` call, and send the request through the streaming path.

```csharp
var parameters = new MessageCreateParams {
    Model = "claude-opus-5-6",
    MaxTokens = 128000,
    Messages = [new UserMessageParam { Content = "Write the full maintenance manual." }],
};
```

This `MessageCreateParams` is the non-beta type from `Anthropic.Models.Messages`, which is the one that matches `client.Messages`.